The output template of the Zoom plugin's SDK Upgrade Workflow is a Markdown "Upgrade Plan" for one product/platform. It lists the current version, target version and source RSS feed, then one block per hop (a jump between Zoom SDK versions), and closes with a replacement map, risks and rollback.

```markdown
## Upgrade Plan: <product/platform>

- Current: <x.y.z>
- Target: <a.b.c or latest>
- Source feed: <rss_url>

### Hop 1: <x.y.z -> x.y+1.z>
- Release notes:
  - <url>
- Breaking/deprecations:
  - <item>
- Required changes:
  - <item>
- Validation:
  - <item>

### Hop 2: <...>
...

## Deprecated -> Replacement Map
- <old> -> <new>

## Risks
- <risk>

## Rollback
- <rollback step>
```